**Is there a recommended session lifecycle for building software with Claude's memory tool?**

*Looking for the short version that I can paste into our team wiki.*

Yes. The multisession software development pattern for the Claude memory tool (file storage under `/memories` that persists across conversations) has three parts:

1. **Initializer session.** The first session creates the memory files before any substantive work starts.
2. **Subsequent sessions.** Each later session opens by reading those memory files, which restores the project state.
3. **End-of-session update.** Before finishing, a session edits the progress log, the memory file that tracks status, to record what it completed and what remains.

The third step gives the next session an accurate starting point, so it applies to every session in the project.